Cross-session messaging in Claude Code lets Claude pass a text message from one of your sessions to another with the `SendMessage` tool. Three controls restrict it:

- `isolatePeerMachines` set to `true` requires your approval before `SendMessage` reaches a cloud session or a Remote Control session on another machine.
- `crossSessionInbound` set to `refuse` refuses the messages that your other sessions send with that tool.
- Permission deny rules remove the tool from a session.

The first and third act on what Claude sends, and the second acts on what a session receives.